Concluding that nobody at Anthropic viewed your data takes more care than seeing an empty result. On Claude Platform, anything held in customer-owned storage currently goes without an Access Transparency record, so silence tells you nothing about it. Recent access may also be missing, since events can trail the access by up to 2 business days. For data that Access Transparency does cover, no recorded access is what an Activity Feed free of `anthropic_access` events shows.